**Do I really have to walk through all the nested content blocks in TypeScript just to find a subagent's ID?**

No, there is a shortcut. In the TypeScript Claude Agent SDK, the ID appears as `agentId: <id>` in the Agent tool result when a subagent completes. Keep only messages of type `"assistant"` or `"user"`, turn their content into one string with `JSON.stringify`, and match a pattern against it. This avoids traversing nested block types:

```typescript
import { type SDKMessage } from "@anthropic-ai/claude-agent-sdk";

function extractAgentId(message: SDKMessage): string | undefined {
  if (message.type !== "assistant" && message.type !== "user") return undefined;
  const content = JSON.stringify(message.message.content);
  const match = content.match(/agentId:\s*([\w-]+)/);
  return match?.[1];
}
```

Call it on each message that `query()` streams. The built-in `Explore` and `Plan` agents can omit the ID, so use a custom agent or `general-purpose` when you need to resume.